To find where the Claude Agent SDK is wrapped in Anthropic's minimal chat demo, look at `ai-client.ts`. REST and WebSocket traffic is served by the Express server in `server.ts`. Managing chat sessions falls to `session.ts`, keeping chats in memory is the job of `chat-store.ts`, and TypeScript types are in `types.ts`. All five files make up the `server/` directory of Simple Chat App (`simple-chatapp`) in the GitHub repository anthropics/claude-agent-sdk-demos.